Every notification from a staffing agency's new Claude event bot reads "user_actor happened." The developer's code flattens each record and picks up the wrong field.

An `Activity` record from the Compliance API's Activity Feed has two fields named `type`. The top-level one names the event, while the one inside the `actor` object describes who acted:

```json
{
  "id": "activity_01DeFgHjKmNpQrStUvWxYzAb",
  "created_at": "2026-04-10T08:09:10Z",
  "organization_id": "org_01Wv6QeBcDfGhJkLmNpQrSt8",
  "organization_uuid": "abcdef01-2345-6789-abcd-ef0123456789",
  "actor": {
    "type": "user_actor",
    "email_address": "user@example.com",
    "user_id": "user_01TuVwXyZaBcDeFgH2JkLmN4",
    "ip_address": "192.0.2.34",
    "user_agent": "Mozilla/5.0..."
  },
  "type": "claude_chat_created",
  "claude_chat_id": "claude_chat_01CdEfGhJkMnPqRsTuVwXyZa",
  "claude_project_id": "claude_proj_01KGp4eZNug9ri4kE35RSppq"
}
```

Here the event is `claude_chat_created`. The actor is a `user_actor`, shown with `email_address`, `user_id`, `ip_address` and `user_agent`. The bot should take the event name from the outer `type`, the person from `actor`, and the time from `created_at`. This example also carries `id`, `organization_id`, `organization_uuid`, `claude_chat_id` and `claude_project_id`, so the message can say which chat and project were involved.